# Handoff memo: what an Owner does during a tunnel CA replacement

**To:** the Owner or Primary Owner of our Claude Enterprise organization
**About:** replacing an MCP tunnel's certificate authority (CA)

Your controls are on the tunnel's page under **Organization settings > Tunnels** in claude.ai. Please act only when the operator asks, because timing matters.

**The action to hold back.** Revoking a CA takes effect immediately. An install that still uses it fails its requests until you add the CA again or the operator replaces it. Wait for word that all installs serve the new certificate and that a tool call through the tunnel succeeded. Then open **Certificates** and revoke the CA whose fingerprint matches the old one that the operator recorded.

**If the team supplied its own CA and key,** you appear twice in this order:

1. Operator records the old CA's fingerprint.
2. Operator creates the new CA.
3. You and the operator add it to the tunnel.
4. Operator issues a server certificate from it.
5. Operator checks the certificate and restarts or reloads the proxy.
6. Operator moves the new `ca.key` into the secrets manager.
7. Operator runs the tool-call test.
8. You revoke the old CA.

**If the setup component created the CA,** the operator first needs a setup token, which you create under **Setup tokens**. Don't revoke it early: the token is kept until the tool-call test passes. After that, revoke every setup token issued for this replacement, skipping any already revoked. On a Helm install, the operator also deletes any remaining `tunnel-setup` Secret, the Kubernetes Secret created to hold the token.